Topaz et al. (Lancet 2026) is the study of AI-driven reference fabrication cited in the Claude marketplace listing for the Scholar Sidekick plugin. As the listing reports it, the study found that 1 in 277 biomedical papers in early 2026 contained at least one fabricated reference. Scholar Sidekick's `verifyCitation` tool is intended to detect the fabrication pattern that the study documented.